Shared context is one of three reasons Anthropic gives for using a single agent loop with progressive disclosure, in its October 22, 2026 article on folding subagents. For longer-running agents, Anthropic wants the context from several different tasks to sit in the main context window. An agent that has seen each earlier step's result can connect those results, which Anthropic says leads to richer outputs and better insights than a set of summaries handed back by subagents. It also means fewer context windows and fewer lossy handoffs.